**What can users watch during a long stretch of reasoning?**

A chat interface that streams summaries of the model's reasoning has none to show until Claude Opus 5.6 finishes that reasoning. To fill the gap, use thinking titles (beta) in place of the summaries, or indicate progress by some other means. The wait also affects timeouts: set a higher one for LiteLLM or any client that waits for text. The underlying behavior is the timing of thinking summaries on Claude Opus 5.6, where each one arrives only once the reasoning is over.